Webhook IAM actions on Claude Platform on AWS authorize the routes under `/v1/webhooks`. There are six, and the last is dedicated to regenerating a webhook's signing secret:

| IAM action | Route |
| --- | --- |
| `ListWebhooks` | `GET /v1/webhooks` |
| `GetWebhook` | `GET /v1/webhooks/{id}` |
| `CreateWebhook` | `POST /v1/webhooks` |
| `UpdateWebhook` | `POST /v1/webhooks/{id}` |
| `DeleteWebhook` | `DELETE /v1/webhooks/{id}` |
| `RotateWebhookSecret` | `POST /v1/webhooks/{id}/regenerate_signing_secret` |

Granting `UpdateWebhook` does not cover the regeneration route.